**Giving a feature to one group only**

*Q: We'd like our developers to have Code in Claude Desktop, but we don't want it turned on for everybody else in the organization. Can Claude for Government do that without splitting us into two organizations?*

It can. Product availability, on the Config page under Settings, decides which products and features members get, and you can treat one directory group differently from the rest of the organization.

1. In the admin view, open Config, turn Code in Claude Desktop off for the organization, and save.
2. Choose the developers' directory group in the scope bar, the control at the top that shows which level you are editing.
3. Turn Code in Claude Desktop back on for that group and save.
4. Choose the organization again in the scope bar.

Directory groups come from directory sync (SCIM provisioning).